**Covering production, staging and development workloads**

When AWS workloads in several environments all need the Claude API through Workload Identity Federation, one broad prefix could be stretched across them, but that is the setup to avoid. A team with production, staging and development creates three separate rules. Each environment then gets a federation rule of its own, with the `match` block locked as tightly as that use case allows.